**Q: I figured the Claude 4 Invite Contest had one grand prize for whoever referred the most people. Is that how the winner was picked?**

It worked differently. The Claude 4 Invite Contest was a random drawing with many winners, not a ranking of top referrers. Ten winners were randomly selected each day, with the drawings running from May 27 to June 4, and the prize was four months of the Max plan for the Claude apps.

Referral counts still mattered, but only for the odds. Participants received one entry for each unique new user who signed up through their link and sent Claude at least one message, up to 100 entries, and more entries meant a better chance of being drawn.